**How does a Claude Code feature go from missing on one launch to present on the next? I didn't change any settings between the two.**

The difference is saved feature flags. Claude Code turns some features on through flags it fetches from Anthropic, and such flag-gated features can be missing in a first session: after an install, after an upgrade that adds the feature, or after Anthropic turns the feature on. When Claude Code fetches the flags during that session, it saves them on the machine. Your second launch started with those saved flags, so the feature appeared.

The saved flags belong to that machine. In an environment that lacks the flags an earlier session saved, such as a CI container, each run counts as a first session.